The setting labeled **Safety Case and Transcript storage** decides where Anthropic sends a workspace's Safety Cases and Transcripts (readable copies of prompts and responses) in the Enterprise Frontier Safeguards beta. Claude Platform treats it as optional. Claude Platform on AWS and Claude Models on Google Cloud (Anthropic managed) both require it. When it shows **Not copied to your storage**, Anthropic doesn't copy Transcripts or Safety Cases to your storage.